**Choosing the principal for a Terraform-managed agent's runs**

Runs of a Claude Managed Agents agent have an execution principal, and the Anthropic Terraform provider lets a configuration state it as either an AWS role or a service account. The AWS option is the `aws_role` block, while the other option is the `service_account` block, which has nothing to fill in. Neither block is required. Both are nested under the `execution_identity` attribute of the `anthropic_beta_agent` resource.

```terraform
execution_identity = {
  aws_role = { role_arn = "arn:aws:iam::123456789012:role/my-agent-runner" }
}
```